An Agent Skill is a modular add-on to Claude's functionality. Every Skill carries instructions and metadata, and it may also carry optional resources such as scripts and templates. On a supported model such as claude-opus-5-5, Claude uses a Skill automatically when the Skill is relevant to the request. A Skill for writing weekly status reports, for example, could hold the writing instructions, a report template and a script that tallies figures.